**"Send feedback" and retrying after an image check**

"Send feedback" is an option that a Claude user can choose after an automated image check stops a response. Using it helps Anthropic improve the checks, which can make mistakes. The user's other option is to edit their message and try again. Automated image checks, which stop a response when they flag an image in it, apply to Claude Opus 5.6 and Claude Sonnet 5.6 on individual and Team plans.